**Which actions can a Claude Tag Bundle Domain take? I'm writing a parser and want to handle every case.**

In the beta Claude API, `BetaClaudeTagBundleDomainAction` describes what happens to the requests that a Bundle Domain (a host rule on a Claude Tag Bundle) covers. It is one of two objects, told apart by `type`:

- `BetaClaudeTagBundleDomainAllow`, with `type: "allow"`, lets the requests through.
- `BetaClaudeTagBundleDomainBlock`, with `type: "block"`, refuses them.

Anthropic's API reference notes that more types can be added. A parser should therefore be ready for a `type` value other than `"allow"` or `"block"`.